A radio-ad scriptwriting service plans two Claude API workspaces, one for agencies that qualify for zero data retention (ZDR) and one for the rest. The lead developer assumes that signing Anthropic's agreement will flip the first workspace to ZDR.

Accepting the **Platform Zero Data Retention terms** doesn't do that alone. Separating traffic by workspace requires Legacy ZDR, and without it the organization's workspaces have standard data retention before and after acceptance.

The way to find out is to look at a new workspace's setting on the Data retention page in the Claude Console, at platform.claude.com/data-controls/retention. If the service doesn't have Legacy ZDR, it asks its Anthropic account team about getting it, and does so before separating traffic. Timing matters on the other side too, since accepting the terms too early can give ZDR to end customers who aren't eligible.